An admin trying to explain why a Claude bill is more than a simple count of members should look at how a typical Claude Enterprise agreement is built. Each member adds a platform fee, and on top of that the organization pays for pooled usage counted in tokens, meaning chunks of the text Claude reads and writes. Where a particular company's terms are in question, its own contract decides the answer, because the fee-plus-consumption pattern only describes the typical case.